Under Enterprise Frontier Safeguards (EFS, beta), the Claude Console's **Storage destinations** list labels your own bucket by its state. A registered bucket awaiting activation shows Needs setup (`pending_configuration` in the Admin API). An activated one that no workspace uses shows Ready (`available`). With one or more workspaces set to use it, the label is Active (`active`). A bucket that had a workspace earlier and has none now shows Draining (`draining`), and both the bucket and Anthropic's access must stay in place. The API values come from `status.type` on the External Storage, Anthropic's record of the bucket.